**Questions and answers about the Abo Fles plugin**

*What is Abo Fles, and where is it listed?*
Abo Fles, written ابو فليس in Arabic script, is a plugin in the Claude marketplace on claude.com. By its listing's account, it selects the right Claude model and effort for every subagent, with the aim that cheap jobs stop running on expensive settings.

*Does it change a project's files?*
Its `/init` command adds an Abo Fles override block to the project's CLAUDE.md. The block has tier suggestions, which are based on what the code does.

*Which reviewer looks at code tidiness?*
That is `abofles-cleancoder`, tagged Clean. It covers naming, duplication, dead code, function size and module boundaries, with no behaviour changes.

*Which reviewer would catch double counting in a metric?*
Double counting falls to `abofles-data`, tagged Data, which also checks pipelines, metrics, joins, backfills, freshness and data contracts.

*What does the Compliance reviewer check?*
`abofles-compliance` examines PII exposure, consent, retention and deletion, audit trail and regulatory text. Like the Clean and Data reviewers, it belongs to the Verify side and returns PASS or FAIL with evidence.

*Which event entries does the listing name?*
Three relate to tool calls: `PreToolUse` runs before a call, `PostToolUse` after a call, and `PostToolUseFailure` after a call fails. Two relate to compaction: `PreCompact` runs before a conversation is compacted and `PostCompact` after it. `PermissionDenied` is listed too, without a description.